**Ten items to track after a cease-and-desist draft is approved**

Approval of the draft leaves ten things to confirm. The approver does a final read and signs; every `[VERIFY]` is resolved and every `[CITE]` is filled and verified; privilege markings come off the outgoing letter. Delivery is carried out and proof of it kept, the compliance deadline is calendared, an escalation plan exists in case there is no response, and the matter is created in `matters/` if it is missing. Claude is told to record these in `<matter-folder>/cease-desist/<slug>/checklist.md` by the cease-desist skill of the ip-legal plugin in Anthropic's claude-for-legal repository.